**Q: For Managed Agents in Python I've seen `agent` passed as a string in one place and as a dict in another. Is one of them a mistake?**

Both are valid. In the Anthropic Python SDK, `client.beta.sessions.create` can point at an existing agent by its plain ID, or by a dict that carries the ID and a version:

```python
# Plain ID
session = client.beta.sessions.create(
    agent=agent.id,
    environment_id=environment.id,
    async_tools={"type": "enabled"},
)

# ID and version
session = client.beta.sessions.create(
    agent={"type": "agent", "id": agent.id, "version": agent.version},
    environment_id=environment.id,
    async_tools={"type": "enabled"},
)
```

The `agent` object comes from `client.beta.agents.create`, and `environment` comes from `client.beta.environments.create`. Agents are versioned, and the dict form names the version explicitly, along with `"type": "agent"`. Either form requires that the agent was created beforehand.